The Snowflake dialect notes in the `data-context-extractor` example skill, part of the `data` plugin in anthropics/knowledge-work-plugins, list three date functions:

```sql
DATE_TRUNC('MONTH', date_col)
DATEADD(DAY, -1, date_col)
DATEDIFF(DAY, start_date, end_date)
```

In these forms the date part is quoted for `DATE_TRUNC` and unquoted for `DATEADD` and `DATEDIFF`. The queries written for the fictional ShopCo reuse them, as in `DATEADD(DAY, -30, CURRENT_DATE())` within the Daily GMV by Channel query, where GMV stands for Gross Merchandise Value.